**My friend runs a small wedding planning business and wants a deck for clients. Would the Desert Rose theme from Anthropic's theme-factory skill suit that, and what else is it meant for?**

Wedding planning is one of the uses the theme names. The Desert Rose file in the theme-factory skill of the anthropics/skills GitHub repository has a "Best Used For" heading that lists five fits: fashion presentations, beauty brands, wedding planning, interior design and boutique businesses. The same file describes Desert Rose as a soft and sophisticated theme with dusty, muted tones for elegant presentations.